For looking up records in recruiting data through Claude, four tools are offered: `search_records_by_name`, `filter_records`, `get_record_details` and `describe_object_fields`. They sit beside `search_product_docs` in a set of 16 tools in total, all of which belong to the Ashby plugin in the Claude marketplace.